# Design Note: Choosing a Message Type for New Information

An agent on the Claude API often learns things mid-conversation. With preserved thinking, which Claude Fable 5.2 has, the top-level `system` prompt and earlier messages are part of the record that each `thinking` block is verified against. New information is therefore appended at the end, and the design question is which kind of message should carry it.

| Information | Where it goes |
|---|---|
| A changed session fact, such as the environment or a feature flag | A new appended message stating the change |
| A file the user expects Claude to follow | A user message is acceptable |
| Text the user would not expect Claude to trust, such as stored memory or a file other people can edit | Only a `tool_result` |

The appended `role: "system"` message suits changes that need the weight of the system prompt. It carries system-prompt authority, which makes it as strong as re-rendering the prompt, yet it leaves earlier thinking valid. Once sent, it joins the record against which later thinking blocks are checked.

```json
{"role": "system", "content": "Primary working directory: /repo/worktrees/x (was /repo)"}
```

On Claude Fable 5.2 this plain form works without a beta. Only two kinds of addition require one: the `clear_at` field, which scopes a system message to one turn, and the tool-change blocks `tool_addition` and `tool_removal`.

The line between the two file rows is the user's expectation of trust. A style guide that the user wrote and wants followed can be placed in a user message. A shared notes file that teammates can edit, or an entry from stored memory, enters the conversation solely as `tool_result` content.